Many turns into an agent loop on Claude Platform, the history may be carrying hundreds of tool outputs that mattered at the time and no longer do. They keep occupying the context window as `tool_result` blocks. A developer can have those spent results removed from the history and let the agent continue in the existing conversation, without restarting it. The feature that provides this trimming is context editing.